**What prompt caching is for in the Claude API**

Prompt caching exists to reduce cost. The Claude API caches large context, such as a long system prompt or a big document, and the savings can reach up to 90%. That percentage is an upper bound on what caching saves. The feature works as a prefix match, so any byte change in the prefix, the leading part of the request, invalidates everything after the change. In the Python SDK, caching is requested with `cache_control`, given either as a top-level argument or on individual content blocks.